An engineer on an internal tools team is writing the server handler that returns a filled-in template to a Model Context Protocol (MCP) client. His first draft sends back a bare string of text, and he isn't sure what structure the reply should have.

The template is an MCP prompt, and the handler answers `prompts/get`. In specification version 2026-07-28, the example of a resolved result has `"resultType": "complete"`, a `description` and a `messages` array. Each message has a `role`, either "user" or "assistant", and a `content` object:

```json
{
  "jsonrpc": "2.0",
  "id": 2,
  "result": {
    "resultType": "complete",
    "description": "Code review prompt",
    "messages": [
      {
        "role": "user",
        "content": {
          "type": "text",
          "text": "Please review this Python code:\ndef hello():\n    print('world')"
        }
      }
    ]
  }
}
```

His string belongs in the `text` field of a content object whose `type` is "text".